Mode 600, with the proxy's own account as owner, is what three files need on a VM while a self-hosted Agent Proxy update in Claude Code is being undone: the key file, `interception-ca.pem`, and `tls.key`. Ownership and modes are among the items put back in a single restore, alongside the version, the systemd unit, the settings, and the request hook. First, compare the pre-update record with the current state of the machine. That comparison and joint restore form the Agent Proxy rollback.